A trivia-game studio has writers experimenting with question prompts all day while players get live hints from the same Claude model. The lead developer has been asking writers to book time slots so that both groups aren't drawing on one set of rate limits.

Claude in Microsoft Foundry has a cleaner answer. A deployment is a model instance that you call through the API, and you can create multiple deployments of the same model under different names to manage separate configurations or rate limits.

She could deploy the model twice in her Foundry resource, naming one `trivia-live` and the other `trivia-drafts`. The deployment name is what goes in the `model` parameter, so the game sends `model="trivia-live"` and the writers' tool sends `model="trivia-drafts"`. Names deserve some thought, as they cannot be changed after creation.